**Q: I maintain Claude API clients in both Ruby and PHP. What should the final fallback clause be in each error chain?**

Both chains end in the status base class, after the specific classes. With the Ruby SDK, rescue in this order:

1. `Anthropic::Errors::NotFoundError` (404)
2. `Anthropic::Errors::RateLimitError` (429)
3. `Anthropic::Errors::APIStatusError`

With the PHP SDK, whose classes live in `Anthropic\Core\Exceptions\*`, catch in this order:

1. `NotFoundException` (404)
2. `RateLimitException` (429)
3. `APIStatusException`

The shape is identical in the two languages: the most specific subclasses come first and the base class closes the chain. Ruby names end in `Error` and PHP names end in `Exception`, so the fallback is `APIStatusError` in one and `APIStatusException` in the other.